**Claude Code lists two Datadog hosts in its network requirements. Is there one switch for both, and do our Amazon Bedrock users send data there too?**

One variable covers both. Setting `CLAUDE_CODE_DISABLE_NONESSENTIAL_TRAFFIC` disables traffic to `http-intake.logs.us5.datadoghq.com` and `browser-intake-us5-datadoghq.com`. These two intake hosts carry only optional operational telemetry: telemetry events on the first and error reports on the second.

Your Bedrock users don't send to either one. Claude Code sessions on third-party providers never contact these hosts. That holds even when a platform sets `CLAUDE_CODE_PROVIDER_MANAGED_BY_HOST` and telemetry metrics default on, so that combination is no reason to add the Datadog hosts to your allowlist.